A cloud cleanup at a theater-ticketing company flags a bucket for retirement. It turns out to be the storage behind the safeguards on an internal Claude seating-report tool, and the developer must choose between swapping it and dropping it.

Customer-owned storage in Enterprise Frontier Safeguards (EFS), in beta on Claude Platform, is only partly reversible. The company may change to a different bucket. It may also stop using its bucket, but that takes the workspace off EFS. To keep the tool safeguarded, the developer changes buckets.

The replacement should be planned for one Anthropic organization only, so a bucket serving another Anthropic organization is the wrong candidate. Using customer-owned storage can also permanently turn on Access Transparency, the record of Anthropic personnel access to covered data.